**`claude.ai` OAuth endpoints and Graph calls in a capture of Claude for M365**

`claude.ai/v1/oauth/device_authorization` and `claude.ai/v1/oauth/token` are the two endpoints that the Claude Office add-in frame calls during a Claude account sign-in. A network capture of that sign-in on a test machine contains no request to `pivot.claude.ai/auth/callback`. The same kind of capture can verify Microsoft Graph traffic: the add-in calls `graph.microsoft.com` directly, using a bearer token that `login.microsoftonline.com` issued and that never transited an Anthropic domain.